**Q: My server is connected to Claude Science under the wrong account. I signed out of Claude Code on it, expecting that to reset things, but nothing changed. Why?**

Signing out of Claude Code doesn't change the account on a machine that you connected to Claude Science (beta) as your own compute, such as a server, lab machine, or cluster.

To switch accounts, run the **Add compute** command on the server again with this flag added to the end:

```
--switch-account
```

The account is worth getting right. When a connected machine is missing from the list or stops responding, one thing to check is that you signed in there with the same Claude account and organization.